A company may run a system that has no connector to Claude's manufacturing plugin. In that case, Anthropic's instruction is to export from the system on a regular basis and save the exports to Microsoft 365, so that Claude can work from the files. Microsoft 365 is itself one of the four connectors in the plugin, which is named Claude for Manufacturing.